Lena's first small agent ran, and she was pleased enough to switch on three more groups of tools, add two helper agents and paste in a page of instructions all at once. The next run disappointed her, and she could not tell which change was responsible. Lena, who builds internal tools for a museum, is using the Freeform breakout, the build-your-own exercise in Anthropic's agent-sdk-workshop repository.

The recommended practice in Freeform, after a minimal first run, is to add one thing at a time. One thing means one more tool category, or one sub-agent (a helper such as `writer` or `verifier`), or one more paragraph of the system prompt. Each addition is followed by another run from the repo root:

```bash
./workshop breakout freeform
```

Lena returns `config.py` to her minimal version and adds a single tool category.